A helpdesk-software maker has a power user who pasted the company's server address into Claude by hand, and another whose first connection attempt failed. Neither was invited to create an account on the spot.

Both outcomes are expected with sign-up from your connector, part of the Signing in with Claude beta. Claude omits the **Continue with Claude** dialog box when someone adds the server as a custom connector, which covers the first user. It also omits the box when the connector's button reads **Reconnect** or **Re-authorize**, for example after a failed connection, which can explain the second. A third connector-side cause is worth ruling out: no dialog box appears if the connector displays a form in Claude before connecting, such as a region picker, a field for a server URL, or any other required field.